**The indentation line for quotes and code in lists**

The indentation line is a system prompt sentence for Claude Opus 5.6 that keeps a bulleted list in one piece:

```text
When a quote or code block belongs to a bullet, indent it under that bullet so the list stays one list.
```

It addresses the model leaving a block unindented at the end of a bullet, which splits the list. Anthropic's testing saw the problem most often in messages written through a tool, and the line stopped it. Add it if the problem appears.